**The Anthropic Python SDK wants an `identity_token_provider`. What should that function actually do on Google Cloud? Hand-roll an HTTP call?**

Google's Python modules can fetch the token for you. The provider is a function that returns a fresh Google identity token, which the SDK exchanges for a Claude API access token under Workload Identity Federation. Build a `Request` and hand it to `fetch_id_token`:

```python
import google.auth.transport.requests
import google.oauth2.id_token

AUDIENCE = "https://api.anthropic.com"


def fetch_google_identity_token() -> str:
    request = google.auth.transport.requests.Request()
    return google.oauth2.id_token.fetch_id_token(request, AUDIENCE)
```

The second argument is the audience, here `https://api.anthropic.com`, and it should be the same value as `audience` in your federation rule's `match` block. Supply the function to `WorkloadIdentityCredentials` as `identity_token_provider=fetch_google_identity_token`.